A connection to mcp.wander.md is one of three things bundled in a Claude marketplace plugin for working with Wander notes. That connection comes from the component called Wander, and alongside it sit two further components, wander-notes and wander-onboarding. All three belong to the plugin listed as Wander.md.